Only one theme stands in a Claude Code session at any moment, which matters when a second backdrop mod is installed alongside Anthropic's Theme examples plugin. After a preview or a fireworks show from Theme examples, the window is left bare until the other mod sets its backdrop again. On newer versions of Claude Code, clearing a theme removes the one currently in place, even if a different plugin set it.